A newly hired engineer is trying to learn how his company handles billing retries. He suspects that part of the answer sits in a design document, part on a wiki page and part in the code itself, and he does not want to hunt through three systems separately.

The Glean connector in the Claude marketplace addresses this kind of scattered search. According to its listing, it lets Claude search across all of an organization's connected data sources, with documents, wikis and code repositories given as examples "and more." The reach is defined by the word "connected": the search covers the sources that the organization has connected. Among the connector's tools are `search` and `code_search`. With Glean added to Claude, the engineer can put his question about billing retries to Claude, which can then search all three kinds of material.